**Is Claude structured outputs available through cloud providers?**

*We reach Claude through AWS and Google Cloud rather than directly. Last I heard, schema-constrained JSON was a beta limited to Anthropic's own API. Still true?*

No, that picture is wrong on both counts. Structured outputs, which makes Claude's responses conform to a JSON Schema you supply, has stable status on all of these platforms:

- Claude API
- Amazon Bedrock, including bedrock-runtime
- Claude Platform on AWS
- Claude Models on Google Cloud, in both the Anthropic managed and the Google managed offering
- Microsoft Foundry

For your setup, the Bedrock, Claude Platform on AWS and Google Cloud routes are all covered as stable.